**Where does Claude for Outlook get its Graph token, and where is it kept?**

It gets the token through Nested App Authentication, a mechanism in which the Office host brokers the Microsoft Graph access token directly into the add-in on the user's machine. The add-in then calls `graph.microsoft.com` itself, so the token never reaches `pivot.claude.ai` or any other Anthropic endpoint.

As for storage, the Microsoft Authentication Library (MSAL) caches the token in the browser's local storage. One exception applies: while a member is signed in to Claude for Outlook with an organization that manages the add-in from the Enterprise Admin Console, MSAL holds new copies of the token in memory only.